A value containing `/` or `+` needs careful URL encoding, double-encoding where needed, when it is passed to a Zoom endpoint whose docs ask for a UUID. That identifier is the Meeting UUID, which some past-instance, recording and report operations take. Many standard meeting operations take the numeric Meeting ID instead. These "ID Sanity Rules" appear in the REST API preflight runbook of the partner-built Zoom plugin, hosted in Anthropic's knowledge-work-plugins repository on GitHub.